**`claude import` isn't available to me, and the error mentions `~/.claude/settings.json`. So I paste my MCP servers in there, right?**

No. Claude Code doesn't read MCP servers from `~/.claude/settings.json`. Of the configuration that `claude import` carries, that file holds only the permission mode.

When feature-flag fetching stays off, such as on Amazon Bedrock or with `DO_NOT_TRACK` set, `claude import` remains unavailable and you set things up manually:

- Add each MCP server with `claude mcp add`.
- Create the `CLAUDE.md` files you want to carry over.
- Create your skills and commands.
- Create your subagents.

Use `~/.claude/settings.json` for the permission mode part of that configuration, and handle everything else on the list through those steps.